**Q: Our CFO pings me with one-off questions like "why did this number move?" Can Claude Cowork do more than draft a SQL snippet for these?**

Yes. Claude Cowork can take an ad-hoc data question from the business through to a finished answer. It writes the SQL and runs it against the warehouse. It then explains in plain English what is driving the number and produces a chart spec you can add to a dashboard. You end up with the query, the chart and the written answer. Cowork runs the SQL through a connected system such as Databricks, and it reads your schema and metric definitions from a working folder you point it at.